**Q: We use Claude Platform on AWS, not Bedrock. Does that mean the server-side refusal fallback is available to us?**

Don't count on it. The server-side `fallbacks` parameter is a beta Claude API feature that re-runs a refused request, such as a `claude-fable-5-2` call declined on policy grounds, on another model inside the same call. It is unavailable on Amazon Bedrock, Vertex AI and Microsoft Foundry, and Anthropic's docs don't list it for Claude Platform on AWS either.

On all four platforms the route to refusal fallback is client-side: register `BetaRefusalFallbackMiddleware` on your Anthropic Python SDK client instead of putting `fallbacks` in the request. Fallbacks are opt-in, so with neither mechanism in place a refused request simply stops with `stop_reason: "refusal"`.